Some MCP tools are marked app-only with `_meta.ui.visibility: ["app"]`, and in Claude Code they are hidden from the model. Mods gained a way to call these tools in Claude Code 2.1.353, while the model still doesn't see them. The release did this by giving `$.mcp.call` a new option:

```js
{ asApp: true }
```